**Where `user_message_uuid` is omitted**

`user_message_uuid` is the TypeScript Agent SDK field that echoes the `uuid` of the message a turn answers. Claude Code leaves it out in four cases:

- Reply frames other than the first replies (a turn's first reply, and the first reply after the answered message changes).
- Subagent frames.
- Turns that answer no message of yours, or that answer a message you sent without a `uuid`.
- Results that answer no message you sent, such as the zeroed result after a crashed worker process.